**Briefing: the `documentation` skill in Anthropic's Engineering plugin**

Anthropic's GitHub repository anthropics/knowledge-work-plugins contains an Engineering plugin, a software engineering plugin designed primarily for Cowork, Anthropic's agentic desktop application, that also works in Claude Code. One of its skills is named `documentation` and is defined in the file engineering/skills/documentation/SKILL.md. Its job is to write and maintain technical documentation that is clear and maintainable, for a range of audiences and purposes.

The plugin is installed with two commands:

```bash
claude plugin marketplace add anthropics/knowledge-work-plugins
claude plugin install engineering@knowledge-work-plugins
```

**When it applies.** The skill's description names five trigger phrases: "write docs for", "document this", "create a README", "write a runbook" and "onboarding guide". The description also extends the skill to any case where the user needs help with technical writing in some form, and it gives API docs, architecture docs and operational runbooks as examples.

**What it covers.** Five document types are defined, each with its own list of contents:

- README
- API documentation
- Runbook
- Architecture doc
- Onboarding guide

**How it says to write.** After the document types, the skill sets out five numbered principles of technical writing:

1. Write for the reader
2. Start with the most useful information
3. Show, don't tell
4. Keep it current
5. Link, don't duplicate

The document types describe what a given document should contain, while the principles describe how the writing should be approached.